Improving the skill that lost a blind comparison, rather than critiquing the agent that executed it, is the aim behind three of the guidelines for analyzing such a result. A remark like "instructions were unclear" is not enough, and the analysis should quote the skill text or transcript that shows the problem. Suggestions should name concrete changes instead of offering vague advice. These rules, headed "Be specific", "Be actionable" and "Focus on skill improvements", govern the Post-hoc Analyzer agent in the skill-creator plugin.